**My agent config seems to want two `predefined_agents` lists under `multiagent_20261001`. Aren't they duplicates of each other?**

They look alike but answer different questions. In the Anthropic Terraform provider, on the Claude Managed Agents resource `anthropic_beta_agent` (which calls a beta API), the list under `subagents` names the agents that this agent can delegate to. The list under `workflows` names the agents that a workflow can use. The resemblance comes from both settings taking the same shape:

```hcl
multiagent = {
  multiagent_20261001 = {
    subagents = { enabled = { predefined_agents = [
      { agent = { id = anthropic_beta_agent.researcher.id } },
    ] } }
    workflows = { enabled = { predefined_agents = [
      { agent = { id = anthropic_beta_agent.reporter.id } },
    ] } }
  }
}
```

Here the researcher is available for delegation, and the reporter is available to workflows.